For K-12 math, Claude is "almost always accurate" in the judgment of Adeel Khan, who adds that it creates the types of problems teachers actually want to use with students. Anthropic's case study, which carries the remark, leaves the Claude model version unspecified. Khan was speaking about a tool at the company he founded that has Claude generate pedagogically sound, intellectually stimulating math problems: the spiral review tool on MagicSchool.